`theme` is the Claude Code setting that determines the interface colors. Its choices include two colorblind-friendly themes, `dark-daltonized` and `light-daltonized`. A user can write the value into Claude Code settings directly, or pick a theme by running the `/theme` command instead of editing the setting by hand.

```json
{
  "theme": "dark-daltonized"
}
```